**Chain 1 in Claude for Manufacturing: members, steps and metrics**

Claude for Manufacturing is an Anthropic plugin kept in the GitHub repository anthropics/claude-plugins-official. Its README describes it as a reference implementation that is not actively maintained or monitored. One of its skills, `rfq-to-quote`, carries a request for quotation (RFQ) from the customer's inquiry to a drafted quote, and that skill is the plugin's Chain 1.

Three member skills make up the chain: `customer-inquiry-intake`, `data-consolidate` and `quote-build`. The design step, which builds an internal estimating model of the part, has no member skill of its own. `rfq-to-quote` runs it directly, between `data-consolidate` and `quote-build`.

Claude is instructed to load a member's SKILL.md file before running that member's steps. `customer-inquiry-intake` covers steps 1 to 5, which run when the RFQ lands. It is loaded again for step 2 on return, because customer answers that arrive days later re-enter the chain at step 2. `data-consolidate` covers step 6, which deals with routings, actuals and the backflush check. `quote-build` covers steps 9 to 11. The skill warns that a chain pricing from memory of its members drops the rules that make a price defensible, namely the hours ladder, the default variance threshold and the outbound check.

Ownership of the chain's metrics is assigned to two of those members. Quote turnaround is held jointly by `customer-inquiry-intake` and `quote-build`. Hit rate and the unbid book belong to `quote-build` alone. An RFQ that is allowed to go quiet is one that joins the unbid book.